Reading his login service's logs, Ibrahim notices that requests from a Claude connector identify his farm-sensor server as `https://your-server.example.com/mcp`. A colleague had typed the address with capital letters and a slash at the end, so he wonders which spelling to expect.

Claude sends the RFC 8707 `resource` parameter on both authorization and token requests. Its value is the canonical form of the MCP server URL, including any path component. The canonical form has:

- a lowercase scheme and host
- no trailing slash
- no fragment
- no default port

That explains why the logged value differs from what was typed while keeping `/mcp`. Ibrahim's authorization server should issue tokens with that canonical value as the audience, and his MCP server should accept it when checking `aud`. An audience mismatch is a common cause of "Authorization with the MCP server failed."